Marcus, a customer success manager, finished bundling his account review skills into a Claude Cowork plugin and has spent twenty minutes hunting for a way to push it out to the whole company himself.

He is looking in the wrong place, because distributing a Claude Cowork plugin in an organization works as a hand-off. The route runs through the organization's private marketplace, the admin-managed catalog of company-approved plugins, and someone owns that marketplace. The owner might be a team lead, an enablement or operations owner, or IT. Marcus brings the plugin to that person, and they publish it. They also choose how it lands for everyone else: Available to install, Installed by default, or Required. Marcus's part is to identify the marketplace owner and deliver the plugin to them.